Why would a greeting-card generator work on one Claude model and get a 400 error on Claude Opus 4.6? Its developer ends every request with the first few words of the card's verse, written as though Claude had already said them, so that Claude finishes the line.

That technique is a prefilled response, or prefill: a partial assistant message supplied for Claude to continue from. Starting with Claude 4.6 models and Claude Mythos Preview, the Claude API no longer supports a prefill on the last assistant turn, and requests that contain one return a 400 error.

The fix is to remove the partial assistant message from the end of the conversation and state the wish as an instruction instead:

```text
Write a four-line birthday verse that opens with the words "Another year".
```

Earlier models still accept prefills, which explains why the old setup worked.